Which repository does a deployment attach, where does it land in the container, and which revision is checked out? The Anthropic Terraform provider's `anthropic_beta_deployments` data source answers all three questions with read-only attributes. The repository's GitHub address is in `url`. Its location is in `mount_path`, with `/workspace/<repo-name>` as the default. The branch or commit is in `checkout`, which falls back to the default branch of the repository. All three sit under `items.resources.github_repository`.